Anthropic's September 16, 2026 announcement that Claude Cowork and chat were merging set out what would come after the first rollout to Pro, Max, and Ultra plans. The company said Team and Free plans would follow soon. For Enterprise customers it made a separate commitment: their admins would hear from Anthropic at least 30 days before anything changed for their organizations.